**One complete brief or a trail of corrections**

Two developers give Claude Sonnet 5 the same refactoring job. The first writes a single message that describes it clearly and accurately; the second starts with a vague request and adds details over several replies. The second pattern tends to use tokens less efficiently and sometimes yields weaker performance. The first can help the model work with more autonomy and intelligence and keep extra token usage after user turns low, which is the case for a well-specified task description upfront.